A self-hosted sandbox lets the tools of a Claude Managed Agents (beta) agent run on the developer's own infrastructure. It is the alternative to a cloud environment, where sessions run in an Anthropic-managed sandbox. The quickstart takes the cloud option, which this Python call selects with `"type": "cloud"`:

```python
environment = client.beta.environments.create(
    name="quickstart-env",
    config={
        "type": "cloud",
        "networking": {"type": "limited", "allow_package_managers": True},
    },
)
```